So that agents could learn from every session, Anthropic added a memory layer directly to its managed agent product. The capability was made available in public beta on the Claude Platform, and it comes built in, as part of the product itself. Anthropic announced it as built-in memory for Claude Managed Agents.